**YUV420 (I420) plane sizes**

A YUV420 (I420) frame, the raw video format of the Zoom Windows Meeting SDK, stores its planes in the order Y, then U, then V. The Y (brightness) plane takes one byte per pixel. The U and V (color) planes each cover half the width and half the height, so each is a quarter of the Y size. The Zoom plugin's Windows raw video capture guide gives the formula:

```cpp
size_t ySize = width * height;
size_t uSize = (width / 2) * (height / 2) = width * height / 4;
size_t vSize = (width / 2) * (height / 2) = width * height / 4;
size_t totalSize = ySize + uSize + vSize = width * height * 1.5;
```